**Remote Cowork sessions differ by plan**

Remote Cowork sessions start out enabled on a Claude Team plan and disabled on an Enterprise plan, in organizations whose members see **Chat** and **Cowork** separately. A Team owner who doesn't want them can switch them off whenever they choose. Organizations with HIPAA enabled need to consult Unified Claude Coverage for HIPAA customers to learn whether remote sessions are offered. The control behind all of this is found in **Organization settings > Cowork** and is named **Cowork in the cloud**.